A marine biologist worries that leaning on AI will leave her writing without her own reasoning in it, so she has avoided it altogether. She would still welcome a second pair of eyes.

Claude Academy's AI Fluency for Scientists (beta) course has learners practice balancing their own thinking with AI help. One approach it suggests is to write a paragraph yourself and then ask Claude to improve it. She could write her introduction, share it with Claude, and say:

```
Edit this for clarity.
```

For the next paragraph, again written by her, the course offers a different request:

```
I want this paragraph to be the best that it can possibly be. What are three things I may not be considering that would help me get there?
```

To finish the piece, she keeps going one paragraph at a time.